**Usage and Cost pages in the Claude Console (Claude Platform on AWS)**

The **Usage** page in the Claude Console shows token usage on Claude Platform on AWS by model, workspace, and dimension. Its data can take a few minutes to appear after a request. The **Cost** page breaks cost down by model and workspace. On the AWS side, AWS Cost Explorer shows the aggregated Claude Consumption Unit (CCU) line item, and AWS Marketplace manages invoicing.